Support teams that want the richest experience from Claude's ticket triage, research and response drafting are advised to connect additional data sources through their Claude settings. That step is an enhancement, because the MCP connections bundled with the plugin already let it work out of the box. This advice comes from the Configuration part of the README for the Customer Support plugin, which Anthropic hosts in its knowledge-work-plugins repository on GitHub.